**Is there an import step for `ant apply`?** *I've used other infrastructure-as-code tools. I'm looking for the flag that links a file to an agent that's already live.*

There is none. `ant apply`, the `ant` CLI command that creates and updates Claude API resources from files, manages exactly what its lockfile, `claude-lock.json`, records. It can't adopt an agent that you built in the Claude Console or created with `ant beta:agents create`.

Be careful with a file that mirrors the live agent. The lockfile has no entry for it, so applying it creates a second agent and leaves the original unchanged. The plan shows `create` for that file before you approve, and `--dry-run` prints the plan without changing anything.

For Console-built agents, the **Export as code** download includes a lockfile that tracks them.